At quarter close, the accountant for a veterinary clinic asks for the invoice behind a card charge for the clinic's Claude Team plan. The practice manager has been sending screenshots of the bank statement, which the accountant won't take in place of the document itself.

An organization owner of the Team plan can download the invoice directly:

1. Find the Invoices section.
2. Click the "View" button next to the invoice to open.
3. Wait for a new Stripe tab to open.
4. Click "Download invoice."

The download happens in the Stripe tab, so the new tab is an expected part of the process. If the practice manager isn't an organization owner, there is another route: all Team plan invoices are automatically emailed to the organization's billing email address or addresses.